# Worked example: one Claude Managed Agents webhook event, three attempts

Claude Managed Agents webhooks are in beta on the Claude API and Claude Platform on AWS (beta header `managed-agents-2026-04-01`). Suppose a session goes idle at `2026-03-18T14:05:22Z`, and an endpoint subscribed to `session.status_idled` is having trouble.

| Attempt | Server response | Result |
| --- | --- | --- |
| 1 | 500 | Retried |
| 2 | 500 | Retried |
| 3 | 200 | Acknowledged |

**Spacing.** The waits use jittered exponential backoff between 5 and 120 seconds. Three attempts is the maximum for each endpoint and event. Had the third failed, the event would have been dropped with no queueing and no notice, and the application would have to reconcile by listing or fetching through the API.

**What stays the same.** All attempts carry the same top-level `event.id`, which matches the `webhook-id` header. If the server did its work on attempt 1 before returning 500, this ID lets it recognize later attempts as retries and skip the repeat work.

**What changes.** The `webhook-timestamp` header is stamped when each attempt is signed. The SDK's `unwrap()` helper (Go: `Unwrap()`; Rust: `verify()`; absent in C#) verifies the signature, parses the event and rejects payloads more than 5 minutes old. A regenerated timestamp keeps retries inside that freshness check. The time at which the session went idle is in the payload's `created_at` (Java and PHP: `createdAt`; C# and Go: `CreatedAt`).

**Effect on endpoint health.** An endpoint is disabled with `auto-disabled after sustained delivery failures` only after failing continuously for a sustained period. The measure is uninterrupted duration and not a count, and the 200 on attempt 3 resets that window.